A rare concurrency bug in a trading-card marketplace occasionally sells one card twice. The bug has resisted weeks of investigation, and the lead engineer is willing to spend whatever tokens it takes on one thorough analysis.

On Claude Platform, the `effort` parameter controls how many tokens a model spends, and its `max` level matches this case. On both Claude Sonnet 5 and Claude Sonnet 4.6, `max` is meant for tasks that need the absolute highest capability with no constraints on token spending. In the Messages API request body:

```json
"model": "claude-sonnet-5",
"output_config": {"effort": "max"}
```

Claude Sonnet 5 also offers `xhigh`, intended for the hardest coding and agentic tasks. If the engineer later builds an agent on Claude Sonnet 5 to carry out the difficult fix across the codebase, `xhigh` is the level described for that work.